A version conflict is one reason an update to a Claude Managed Agents agent can be rejected. The troubleshooting list in `cma-api.md`, the CMA API reference of the launch-your-agent Claude Code skill, lists it as "Update rejected (version conflict)" and gives a short fix. Re-fetch the agent, then retry the update with the agent's current `version`.